An analyst drafting a licensing forecast needs a real example of how far staff uptake of an AI assistant can climb after a small start. World Wide Technology (WWT), a privately held global technology solutions provider, offers one in Anthropic's case study. Claude usage at WWT grew from a couple hundred people in the first month to about 9,000 a month, more than any other AI tool at the company, and those employees built more than 200 custom skills. The rollout came in two stages. Engineers adopted Claude first, starting in February 2026. In April, a workforce AI summit gave every employee Claude Cowork, Claude Code and Claude's premium models. WWT also connected company data through MCP servers behind gateways that control who can see what, and gave employees an environment for publishing and hosting the applications they build.